Before writing any code, a contractor named Tomás needs to explain to his client the order in which a Windows meeting app with its own window starts up, runs and shuts down.

The Custom UI Video Rendering example for the Zoom Meeting SDK on Windows, part of the Zoom plugin in Anthropic's knowledge-work-plugins repository, lays out that order:

```
InitSDK (with ENABLE_CUSTOMIZED_UI_FLAG)
  -> AuthSDK (JWT)
    -> JoinMeeting
      -> OnConnecting: Create window + CustomUIMgr + VideoContainer
        -> OnInMeeting: Create video elements + subscribe to participants
          -> Message loop (window events + SDK callbacks)
            -> OnEnded: Destroy everything
```

The app first initializes the SDK with the Custom UI flag, authenticates with a JWT, and joins the meeting. While connecting, it creates the window, the Custom UI manager and the video container. Once in the meeting, it creates video elements and subscribes to participants. A message loop then handles window events and SDK callbacks, and when the meeting ends the app destroys everything it created.